**Self-test: automatic or explicit prompt caching on the Claude API?**

Automatic caching means a top-level `cache_control` field, with the system choosing where the cached prefix ends. Explicit caching means `cache_control` markers placed on content blocks. Pick one for each scenario, assuming a model and platform that support both.

**1.** A tutoring app appends one user message and one reply per exchange.

*Automatic.* It is the right default for multi-turn conversations. The breakpoint follows the latest turn, and the application tracks no markers.

**2.** A support assistant has tools that never change, a product context rebuilt daily, and a conversation that changes every turn.

*Explicit.* The prompt has several stability boundaries, points where content starts changing at a different rate. Automatic caching supplies exactly one breakpoint, which cannot mark them all.

**3.** A team wants a style guide cached for one hour and a working draft cached for five minutes.

*Explicit.* A separate time to live (TTL) per block needs markers. Order matters too: the 1-hour entry has to appear before any 5-minute entry, as in this JSON fragment.

```json
"system": [
  {"type": "text", "text": "<style guide>", "cache_control": {"type": "ephemeral", "ttl": "1h"}},
  {"type": "text", "text": "<draft>", "cache_control": {"type": "ephemeral"}}
]
```

**4.** One agent turn appends 30 positions.

*Explicit.* Beyond 20 positions in a single turn, the 20-block lookback, the window searched for an earlier cache entry, can miss the previous entry.

**5.** One agent turn adds 25 consecutive `tool_use` blocks, answered by 25 consecutive `tool_result` blocks.

*Automatic still fits.* Each run collapses to one position, so these 50 blocks count as two.